The Claude Cookbooks contributing guide, the CONTRIBUTING.md file in the anthropics/claude-cookbooks GitHub repository, asks that pull request titles use conventional commit format. It is the format the guide also prescribes for commit messages:

```bash
# Format: <type>(<scope>): <subject>
git commit -m "feat(skills): add text-to-sql notebook"
```

The type comes from a fixed list in the guide: `feat`, `fix`, `docs`, `style`, `refactor`, `test`, `chore` and `ci`.